**Can my browser agent begin acting before Claude has finished writing its whole response?**

Yes, with early start. Normally the tool runner in Anthropic's Python and TypeScript SDKs, which runs the agentic loop, waits for Claude's response to end before running that turn's calls. Early start lets it begin a call to the browser or computer toolset (both in beta) while the response is still streaming.

Pass two options to the tool runner. In Python they are `stream=True` and `run_tools_eagerly=True`, and in TypeScript they are `stream: true` and `runToolsEagerly: true`.

Your loop needs adjusting as well: with `stream` set, each pass through your loop over the runner gives you a stream, not a message.